A large retailer's purchasing team asked Lena for her company's written support commitments and product manuals. Most of those answers live in her head and in old chat threads. Anthropic's Founder's Playbook for AI-native startups says that when a startup scales its technical operations into enterprise-grade infrastructure, the first step is to convert institutional knowledge into a system that scales. In practice, the founder uses Claude to draft and maintain the written infrastructure that enterprise procurement expects to see. The playbook names product documentation, support playbooks and SLAs (service level agreements) as examples. Its reasoning is that buyers need reassurance that both the product and the organization can be trusted as long-term infrastructure. For Lena, the job covers both drafting these documents with Claude and keeping them maintained afterward.